**The Limited Developer role in the Claude Console**

Limited Developer is one of the Claude Console's six roles. Its permissions are these:

- Use the playground and Claude Code
- Manage API keys and webhook endpoints
- View usage and cost data
- Manage vaults and credentials
- View MCP tunnels

Creating MCP tunnels is an Admin permission, so a Limited Developer's listed access to tunnels is viewing them.